A new Enterprise Admin API key carrying `read:org_audit` is confined to the Claude Enterprise organization in which it was created. Some keys with this scope reach all linked organizations, meaning the organizations under the same parent organization. For such a key, the Compliance API of every linked organization is readable. The Plugins API is treated differently: it is readable only for the linked organizations that have access to it.